Someone on a food-delivery team copied an older Kubernetes login setup when adding a menu-translation service, and now the service can't authenticate. Its Claude API calls return `401` `authentication_error`, and the Claude Console's **Authentication events** tab reports `jwt_kid_not_in_jwks`.

This service gets its identity from Idira Secure Workload Access (SWA) as a JWT-SVID, a short-lived JSON Web Token that Workload Identity Federation exchanges for an Anthropic access token. An SWA trust domain has its own issuer URL and signing keys, so the first check is whether the federation rule's issuer holds the SWA issuer URL and not the Kubernetes cluster's.

To get the SWA URL, request the trust domain from the Secrets Manager API, take `jwt.discovery_endpoints.oidc_discovery_url` and remove `/.well-known/openid-configuration` from the end. If the issuer already has that URL, investigate key rotation and caching next.